The scientific-problem-selection Meta-Framework (Skill 9), in the bio-research plugin of Anthropic's knowledge-work-plugins repository, suggests four habits of personal reflection. Each quarter, the researcher reviews the Decision Tree from Skill 5 and updates milestones. After a setback, the Adversity Playbook from Skill 6 is the document to consult. When stuck, the researcher turns to Problem Inversion from Skill 7. Once a year, a full workflow review takes place, including consideration of new projects.